Workload Identity Federation (WIF), which authenticates workloads using short-lived tokens from an organization's identity provider in place of long-lived API keys, covers every Claude API endpoint. Its coverage also applies when those endpoints are reached through the SDKs, and when they are reached through Claude Code.